**`client.beta.sessions.archive` and its precondition**

`client.beta.sessions.archive` is the Python SDK method that archives a Claude Managed Agents (beta) session. An archived session takes no new events, and its history is preserved. The operation isn't available while the status is `running`, meaning the agent is actively executing. In that case, send a `user.interrupt` event with nothing else alongside it, wait until the status is `idle`, and then archive.

```python
client.beta.sessions.archive(session.id)
```